**Reference Sheet: The 24 Tools of the Jotform Connector for Claude**

The Jotform connector, listed in the Claude marketplace, lets users build forms and study the responses from within Claude. Its listing names 24 tools in a single list. This sheet sorts them into four groups by name to make them easier to remember.

**Building and editing forms (8 tools).** This is the largest group.

```
create_form
edit_form
create_quiz
clone_form
create_smart_pdf_form
open_form_builder
display_form
assign_form
```

**Submissions (4 tools).** A submission is a response that someone sends through a form, and these names all refer to one.

```
create_submission
list_submissions
export_submissions
analyze_submissions
```

**Beyond forms and submissions (6 tools).** Three names in this group mention apps, and the other three mention a sign document, a QR code and an embed code.

```
create_app
edit_app
download_app_mobile_export
create_sign_document
generate_qr_code
get_embed_code
```

**The remaining tools (6 tools).** These names do not mention forms, submissions or apps.

```
search
fetch
upload_file
get_teams
api_request
send_feedback
```

Adding the groups gives 8 + 4 + 6 + 6, which is the full count of 24. Six names begin with `create_`: `create_form`, `create_quiz`, `create_smart_pdf_form`, `create_submission`, `create_app` and `create_sign_document`. Two begin with `edit_`, namely `edit_form` and `edit_app`.